**Two beliefs Anthropic must hold before disclosing without legal process**

A risk of imminent physical harm or death does not on its own lead Anthropic to give a government user information without valid legal process. Anthropic also has to believe that supplying the information without delay may avert the emergency. When it believes both things at once, the case falls under the emergency exception to its legal-process requirement for governmental requests about customers and end users.